The Claude Academy course "AI capabilities and limitations" is organized around four properties of generative AI. Next Token Prediction explains where answers come from. Knowledge covers what the model actually knows and why it can be confidently wrong. Working Memory is what the model is paying attention to right now. Steerability is how much control a person's instructions really give. The course places each of the four on a spectrum that runs from capability to limitation.